The Anthropic Terraform provider is installed by declaring it in the `required_providers` block of a Terraform configuration, with `anthropics/anthropic` as the value of `source`:

```terraform
terraform {
  required_providers {
    anthropic = {
      source = "anthropics/anthropic"
    }
  }
}
```

The provider needs Terraform 1.0 or later. Setting write-only secrets, the arguments that are never stored in Terraform state, raises the requirement to Terraform 1.11 or later.